An astonishing gap between two prompts in a Claude API evaluation invites a conclusion about the model, yet results that surprising usually trace back to a bug in the evaluation. A tidy, confident-looking score offers no reassurance, because broken evals generate those as well while misleading the reader. Before deciding which model, prompt or configuration is better, a developer verifies the eval's soundness.